"Greeting and general guidance" and "product information" are the first two tasks in the car insurance example from Anthropic's Claude customer support agent guide. The first has Claude greet the customer warmly, initiate the conversation, and provide general information about the company and the interaction. The second has Claude explain electric vehicle coverage, answer questions on unique electric vehicle insurance needs, handle follow-up questions about the quote or insurance details, and offer links to sources when appropriate.